**Failing a refund that has no approval**

A refund without an approval on record should end in a `tool_result` block that carries this field:

```json
"status": "failed"
```

To get that behavior, the refund tool accepts the refund's ID as its sole input, and the application's function checks whether that specific refund was approved. The decision then rests on the application's records, even if Claude calls the tool while an approval call is still running. A tool named `issue_refund` built this way illustrates the safe pattern for risky steps in Claude Messages API applications with async tools.